**My agent passes its remaining task budget on every call. Since I started compacting, I'm getting 400s, even on ordinary turns after the summary. Why?**

The `remaining` value is the likely cause. On the Claude API, a task budget's `output_config.task_budget.remaining` field conflicts with on-demand compaction (beta, header `compact-2026-09-04`) in two places. One is the request that sets the `compaction` parameter to ask for a summary. The other is any later request that carries the returned `compaction` block in `messages`. Sending `remaining` in either case returns a 400 error.

That second case explains the failures on ordinary turns, since they include the block. Leave `output_config.task_budget.remaining` unset on the compaction request and on each request that contains the block.